# How to collect the verification values for a Claude Tag authorization server

Before your OAuth 2.0 authorization server can trade access tokens for the identity tokens that Claude Tag sends, it needs the values those tokens are checked against. The console displays them inside the connection form. You must be an organization Owner, or an admin with full Claude Tag management permission.

1. In the admin settings sidebar, open **Claude Tag**, then the **Federated agent access** page, and find the **Authorization servers** section.
2. Click **Connect an authorization server**.
3. Enter your token endpoint in **Token endpoint**.
4. Fill in **Issuer URL** with your server's issuer identifier, such as `https://auth.example.com`. It has to be an HTTPS URL on the same host as the token endpoint. Leave the field empty if your server requires the token endpoint URL as the audience.
5. On the card titled **Set your authorization server to accept these values**, copy four rows: **Issuer**, **JWKS URL**, **Audience**, and **Subject prefix**.
6. Click **Cancel**. Registration of the endpoint comes later, after you have configured the server.

Step 4 determines what the **Audience** row shows. With **Issuer URL** filled in, the audience is the issuer identifier as you entered it. With the field empty, the audience is the token endpoint address in the form the console stores: the host is lowercased, a bare trailing slash is dropped, and everything else stays as entered.

The card has one further row, **Tenant ID for tokens**. It shows your organization ID, which every identity token carries in its `tenant` claim. The same ID appears within the **Subject prefix** value, between `/org/` and `/agent/`.